An IT help desk technician at a small US company gets a ticket from an employee who was blocked from the Claude mobile app on age grounds. The employee asks how an AI app could know anything about his age, and the technician wants an accurate answer to send back.

The explanation lies in state law. In certain US states, new laws require app stores to verify users' ages and share that information with app developers. Claude uses this app-store age information to enforce its minimum age requirement, under which every user must be at least 18 to create and use a Claude account. The technician can tell the employee that the App Store or Play Store on his device identified him as under 18 from his account information, and that the Claude mobile app acted on what the store reported.